**What controls a cloud thread's network, variables, and installs**

Reachable domains, environment variables, network secrets attached to requests, and the software a setup script installs before Claude starts all come from one place in a Claude Code project: its cloud environment. Each new cloud thread begins there. If you haven't chosen one, a default environment is used, and the choice is made under **Project settings > Environment**. The Projects feature is in public beta for Pro, Max, Ultra, Team, and Enterprise plans.